**Q: Is it fair to say Anthropic's AI-native SDLC playbook thinks writing code is no longer the slow part of shipping software?**

Yes. Its opening argument is "Code is no longer the bottleneck." The playbook says the traditional software development lifecycle (SDLC) was designed to maximize efficiency in an era when writing and implementing code was the most time-consuming and expensive stage, and that this is no longer the case. PRDs, estimation rituals and product security reviews existed to force alignment during what could be weeks, months or quarters of development work. The traditional controls also assume that humans perform every step. According to the playbook, many teams have kept the same approval gates, reviews, handoffs and policies, which stalls productivity gains from agentic coding tools like Claude Code.